An online course platform builds lessons with one agent that hands quiz writing to a second agent. When the team halts the quiz writer, the lesson builder is hit as well: one of its sandboxes ends mid-task, and it can't start fresh sessions.

Both effects are expected on a self-hosted Claude Managed Agents server. The lesson builder is a coordinator, an agent that lists another agent as a subagent. Pausing the subagent ends the sandbox of any coordinator session in which the paused agent is running a command, and unpausing doesn't recover that sandbox's processes, logs or files outside a `/workspace` volume. In addition, new sessions of a coordinator that lists the paused agent fail with HTTP `400`, where `error.details.error_code` is `agent_paused`. The team's client can check that code to recognize the cause.